A department head pitches an AI project that only partly overlaps with something the company has banned outright. She argues to product counsel that her version is a special case and hopes for a "maybe."

Step 3 of the use-case-triage skill in Anthropic's claude-for-legal ai-governance-legal plugin is the red line check. Red lines, recorded in the practice profile `CLAUDE.md`, mark what the company treats as an automatic no. If a proposal triggers one, even partially and even in a charitable reading, Claude is to say so immediately:

> "This use case touches [red line]. Your red lines treat this as an automatic no. If there's something different about this situation, that's a conversation for legal sign-off — not a triage call."

The skill says not to soften red line outcomes. Her special-case argument goes to legal sign-off.